**My Enterprise Admin API key has `read:claude_tag`. Is that enough to add a credential to a Claude Tag Bundle and have Claude use it in our support channel?**

No, that scope only lets you read. Making changes, including adding a credential, requires `write:claude_tag` on the Enterprise Admin API key in `ANTHROPIC_API_KEY`.

Two more items are needed on top of the general prerequisites of the Claude Tag API, which is in beta and limited to Claude Enterprise organizations. First, find the Bundle to get its ID, which starts with `capp_`. Second, attach the Bundle to the support channel. A Bundle has to be attached to each Slack channel or workspace where Claude should use its credentials.